A data team's Go tool turns plain questions into database queries with `claude-sonnet-5-6`. They want `claude-opus-5-6` available as a second opinion, yet the request seems to have room for only one model name, and they are unsure where the other goes.

The Claude API's advisor tool (beta, server-side) carries its own `Model` field. The top-level `Model` remains the executor, the model running the request, and the field on the tool names the advisor. Inside `anthropic.BetaMessageNewParams` in the Go SDK, the relevant fields look like this:

```go
Model: "claude-sonnet-5-6", // executor
Tools: []anthropic.BetaToolUnionParam{
    {OfAdvisorTool20260301: &anthropic.BetaAdvisorTool20260301Param{
        Model: "claude-opus-5-6", // advisor
    }},
},
Betas: []anthropic.AnthropicBeta{anthropic.AnthropicBetaAdvisorTool2026_03_01},
```

They send these params with `client.Beta.Messages.New`. No `tool_result` handling is needed for the advisor on their side. Whichever pair they choose, the advisor must be >= the executor, since invalid pairs return 400.